`always_ask` is a Claude Managed Agents tool permission under which a tool call pauses until the client decides on it. The `auto` permission leads to the same pause when it reaches no determination. In both cases the client replies by sending the session a user tool confirmation event, which allows or denies the call. The Anthropic Java SDK builds that event with `BetaManagedAgentsUserToolConfirmationEventParams` and delivers it through `client.beta().sessions().events().send`.